**Exercise with solution: give a coordinator a web-reading helper**

*Task.* In Claude Managed Agents (beta), a `claude-opus-5-6` coordinator currently delegates only to copies of itself. Using the Python SDK, create a helper that looks up product specifications online, then build the coordinator's `multiagent` block so that it can use both the helper and its own copies.

*Solution.*

```python
worker = client.beta.agents.create(
    name="Spec reader",
    description="Low-cost reader. Give it one product; it reports specifications with sources.",
    model="claude-haiku-5-5",
    system="Find the specifications you are asked for. Report each with a source URL.",
    tools=[{"type": "agent_toolset_20260401",
            "default_config": {"enabled": False, "permission_policy": {"type": "auto"}},
            "configs": [{"name": "web_fetch", "enabled": True},
                        {"name": "web_search", "enabled": True}]}],
)

multiagent = {"type": "multiagent_20261001",
              "subagents": {"type": "enabled",
                            "predefined_agents": [worker.id, {"type": "self"}]},
              "workflows": {"type": "enabled"}}
```

Pass that dictionary as `multiagent` in the coordinator's `client.beta.agents.create` call.

*Marking notes.*

1. **Model.** Claude Haiku 5.5 is the default pick for a cheaper worker. Claude Sonnet 5.6, also a smaller current-generation model, is right when the delegated work needs more judgment.
2. **Scope.** The `system` prompt is narrow and the tools are limited to what the job needs.
3. **Web access.** It comes from enabling `web_fetch` and `web_search` in the `configs` of `agent_toolset_20260401`, and `default_config` carries the `auto` permission policy.
4. **Roster location.** The roster is `predefined_agents` within `subagents`. The worker's ID joins `{"type": "self"}` there instead of replacing it.
5. **No inheritance.** An answer that skips the worker's web tools because the coordinator has them is wrong. A roster entry is a reference only, so the worker runs on its own `model`, `system` and `tools` and is billed at its own model's rates.